**Are the API keys we create for our Claude organization stored in plain form at Anthropic?**

No. For keys created under [**Organization settings > API**](https://claude.ai/admin-settings/api-access) in an Enterprise Admin Console deployment, Anthropic stores a hash of the key and not the key itself.

Alongside the hash, it keeps each key's name and scopes, a hint made of the key's first and last few characters, and who created, disabled, or deleted the key and when. These keys belong to your Claude organization and are distinct from API keys for your inference provider or MCP servers, which Anthropic doesn't store and which should stay on users' devices.